# Worked example: a stubborn bug in Claude Code

Priya has a retry routine that occasionally sends the same request twice. This is how she runs the session in Claude Code.

**1. She writes a spec.** It describes the symptom, the expected behavior, and the test command that should pass afterwards. The Claude Code team recommends detailed specs before a handoff because they cut ambiguity, and specific instructions yield better output. Naming the test command also gives Claude verification, meaning a way to check its own work. The team ranks this as its number one tip: once Claude can close the feedback loop itself, it iterates until the result is right.

**2. She raises the effort.** For ordinary complex coding she uses the xhigh effort level, which reasons more deeply than high at less than the full token cost of max. Hard debugging is what max is for, so she runs `/effort` and selects max for this session only, since max drains usage limits faster.

**3. She asks a side question while Claude works.**

```
> /btw what does the retry logic do?
```

The built-in `/btw` command does not interrupt the running task. It answers in a single turn, calls no tools, and sees the whole conversation.

**4. She declines the first solution.** The tests pass, but the patch is clumsy, so she types: "Knowing everything you know now, scrap this and implement the elegant solution." That prompt is meant for the moment after a mediocre first attempt.

**5. She asks for evidence.** With "Prove to me this works," she has Claude diff behavior between `main` and her feature branch.